A research-notes app is rolling out Claude Fable 5.2 gradually, with a flag that can send any live conversation back to Claude Fable 5.1. The engineer expects the two directions to behave alike and wants to confirm it before launch.

They are not symmetric. The model's reasoning travels in thinking blocks within the conversation history. When a conversation goes from Claude Fable 5.1 to Claude Fable 5.2, that reasoning is kept. Going back loses the reasoning that Claude Fable 5.2 contributed, since Claude Fable 5.1 is unable to read those blocks.

The Claude API raises no error on the rollback: it drops the unreadable blocks and the request succeeds. The engineer can therefore upgrade sessions in progress without losing reasoning. If she wants to avoid the loss on rollback, she can apply the flag only to new conversations.